A seller working a deal that is still in flight may need to know how to position, how to handle an objection, or which step to take next. One Claude marketplace listing claims to supply "real-time, cited answers on positioning, objections, and what to do next" for those specific deals. That claim is made for Klue's MCP, the Model Context Protocol connection between Klue and Claude.